`DocumentBlockParam` has a `from_file_id` constructor in the Anthropic Rust SDK, and it turns the ID of a Files API upload into a document reference for a message to Claude. The ID comes from the value that `client.files().upload(...)` returns, passed as `&file.id`. To sit in a list of content blocks, the document block is converted with `.into()`.

```rust
let file = client.files().upload(upload).await?;
let question = MessageParam::user([
    DocumentBlockParam::from_file_id(&file.id).into(),
    ContentBlockParam::text("List the deadlines in this document."),
]);
```